**`final_text`: reading the answer after a Claude agentic loop**

`final_text` is a variable holding the text block of the last Claude API response in an agentic loop, the `while` loop that runs tools as long as `stop_reason` is `"tool_use"`. After the loop exits, `response` refers to that last reply. A `next(...)` expression searches `response.content` for a block whose type is `"text"`, and the block's `.text` attribute contains the natural-language answer. This Anthropic Python SDK code follows a loop that calls `claude-opus-5-6`.

```python
final_text = next(block for block in response.content if block.type == "text")
print(final_text.text)
```